**Q: If the web fetch tool is eligible for Zero Data Retention, that means no record of Claude's fetches can exist anywhere, right?**

That conclusion goes too far. On Claude Platform, the web fetch tool is eligible for Zero Data Retention (ZDR), with restrictions for Covered Models and for some tool versions, and the fetched web content is returned in the API response. A fetch still involves the website being fetched, though. Website publishers might retain request data, such as the fetched URLs and request metadata, according to their own policies. The tool's ZDR eligibility does not change what a publisher may keep about a request for one of its pages.